**Is there a keyboard shortcut to make Claude Desktop go full screen on my Mac? I don't see anything in the menus on my older build.**

Yes, from v1.28929.0 onward. Claude Desktop v1.28929.0, released on 2026-08-11, added the standard macOS full-screen keyboard shortcut. The same release put an Enter Full Screen and Exit Full Screen item in the View menu, so you can switch in and out with the mouse as well. If your View menu has no such item, your copy probably predates that version, and updating Claude Desktop brings both the shortcut and the menu entry.